**Q: Our developers run Claude Code inside WSL, but our managed settings are deployed on the Windows side. Is there a way to make the WSL installs pick those up?**

A: Yes. Since Claude Code 2.1.118, WSL on Windows can inherit Windows-side managed settings. The control is a policy key named `wslInheritsWindowsSettings`. Through that key, Claude Code running in WSL takes on the managed settings that exist on the Windows side of the same setup. The key was introduced in 2.1.118, so that is the minimum version for this inheritance to be available.